**Q: Monorepo here. Can the frontend and backend folders have different rules in Claude's Code Review, without one team's rules leaking into the other's files?**

Yes, through CLAUDE.md files in subdirectories. Code Review for Claude Code, available on Team and Enterprise plans for GitHub pull requests, reads CLAUDE.md files at every level of your directory hierarchy. Rules in a subdirectory's CLAUDE.md apply only to files under that path.

For example, a CLAUDE.md inside `frontend/` affects only files under `frontend/`, and a CLAUDE.md inside `backend/` affects only files under `backend/`. When a pull request newly violates one of those rules, Claude reports it as a nit-level finding, which is a minor issue that is worth fixing but not blocking.